**Generate Diagnostic Report in Claude Desktop**

**Generate Diagnostic Report** is a Claude Desktop menu command, found at **Help > Troubleshooting > Generate Diagnostic Report**. It shows where the app read its configuration from. It's the starting point for troubleshooting setup of the Enterprise Admin Console, the Anthropic-hosted console for Claude Desktop 3P settings. After checking it, match what the user sees, such as an error message, to the corresponding fix.